Beatriz is the only iOS developer at a fitness startup. The onboarding screens change weekly, and she has no time to write automated UI tests just to learn whether any of them feels slow.

Computer use in the Claude Code CLI can drive the iOS Simulator with no XCTest code. The feature lets Claude click, type and see the screen on macOS 14 or later, in an interactive session. Pro, Max and Ultra plans include it, and Team and Enterprise have it in public beta. After enabling `computer-use` in `/mcp`, she describes the flow in plain words:

```text
Open the iOS Simulator, launch the app, tap through the onboarding
screens, and tell me if any screen takes more than a second to load.
```

If Beatriz sends the same prompt in the Desktop app, Claude opens the iOS Simulator pane.